Re-ranking, an added step in which Claude reorders the merged results of a vector and BM25 search, changed the outcome of the test query in the Claude Academy course on Claude with Google Cloud's Vertex AI. For "what did the eng team do with INC-2023-Q4-011?", the Software Engineering section appeared first, ahead of the Cybersecurity section. In that test, Claude identified that the user was asking specifically about the engineering team's involvement with the incident.